To find how many days a user with a linked Claude account was active in Claude Tag in Slack, query the Claude Enterprise List User Activity endpoint (`read:analytics` scope) over a date range. Each active day contributes 1 and each inactive day contributes 0, and the range result adds them up. Grouping with `group_by[]=rbac_group_id` totals every member's active days, so two members active on the same day contribute 2. The nullable field carrying this value is `claude_tag_metrics.active_day_count`.